No client-side sandbox has to be managed when Claude turns search results into tables, visualizations or processed data, because the Python it writes runs server-side. In a Claude API request, one tool locates the sources and another performs the analysis and synthesis:

```json
{
  "tools": [
    { "type": "web_search_20260209", "name": "web_search" },
    { "type": "code_execution_20260521", "name": "code_execution" }
  ]
}
```

These two entries, web search and code execution, form the research agent pattern.